`HKCU\SOFTWARE\Policies\ClaudeCode` is the Windows registry location of a per-user policy for Claude Code. When an administrator deploys new Claude Code managed settings (Claude Code's administrator policy) to the device, for example to add a key for Claude Desktop on third-party (3P), the new settings take the place of the per-user policy. Any keys from that policy that are still needed have to be copied into the new settings before they are deployed.